**`state: enabled` in Update Compliance Settings**

The value `enabled`, sent as `state` to the Claude API endpoint `POST /v1/organizations/compliance_settings` (Update Compliance Settings), has two effects. It turns on the Compliance API for the organization, and it begins the capture of organization activity events. Both come from the same request, whose body looks like this:

```json
{
  "state": {
    "type": "enabled"
  }
}
```